**Usage fields for cached tool definitions**

`cache_creation_input_tokens` and `cache_read_input_tokens` are the Claude Messages API usage fields that track prompt cache writes and reads. When `cache_control` is on the last tool in the `tools` array, the first request's `cache_creation_input_tokens` reflects the token count of all the tool definitions. Later requests sent within the cache lifetime report those same tokens under `cache_read_input_tokens` instead.